# Questions and Answers: Marketplace Success for Claude Code Commands

**Where do the Marketplace Success principles come from?**
They appear in `marketplace-considerations.md`, a reference in the command-development skill of the plugin-dev plugin, kept in anthropics/claude-plugins-official on GitHub. That file ends with a summary of fifteen best practices for slash commands intended for marketplace distribution. Marketplace Success is one of its three five-item groups; the other two are Distribution Design and Quality Standards.

**Which principles belong to the group?**
There are five: Discoverable, Professional, Reliable, Maintainable and User-focused.

**What makes a command discoverable?**
According to the guidance, three things do: a clear name, a good description and keywords that people can search for.

**What does professional mean here?**
It means polished presentation and consistent branding. The file's branded example names the plugin suite that the command belongs to, lists documentation, support and community links, and ends with the line "Powered by Plugin Name v2.1.0".

**When is a command reliable?**
The guidance calls a command reliable when it has been tested thoroughly and handles edge cases.

**How is a command kept maintainable?**
It should be versioned, updated regularly and supported. The file's sample version strategy uses major releases (X.0.0) for breaking changes, minor releases (x.Y.0) for backward-compatible new features and patch releases (x.y.Z) for bug fixes. Its sample schedule ships patches as needed, minors monthly and majors annually or as needed.

**What does user-focused require?**
A user-focused command offers great UX (user experience) and responds to feedback. One example in the file asks users to rate the command as helpful or not helpful, report a bug or make a suggestion, either by replying with an emoji or through `/command feedback`.